**Can I comma-separate several activity types in one parameter when querying the Compliance API Activity Feed?**

The feed's syntax for repeatable filters is array brackets, with the parameter passed once for each value. That applies to `activity_types[]`, `actor_ids[]`, and `organization_ids[]`. Two activity types means two parameters:

```bash
curl --fail-with-body -sS -G \
  "https://api.anthropic.com/v1/compliance/activities" \
  --data-urlencode "activity_types[]=claude_file_uploaded" \
  --data-urlencode "activity_types[]=claude_chat_created" \
  --data-urlencode "created_at.gte=2026-04-01T00:00:00Z" \
  -H "x-api-key: $ANTHROPIC_COMPLIANCE_ACCESS_KEY" \
  -H "anthropic-version: 2026-10-21"
```

That call asks for file uploads and chat creations from April 1, 2026 onward. Repeat `actor_ids[]=...` or `organization_ids[]=...` the same way. A request that uses `organization_ids[]` will not return activities that belong to an account.